**Fetching the accounts that ERP rules map to**

ERP rules on Tres Finance map transactions to entries in a chart of accounts, so those accounts have to be retrieved. Querying `integrationAccount` for non-deleted accounts, with a limit of 500, returns each one's name, value, and type:

```graphql
query {
  integrationAccount(isDeleted: false, limit: 500) {
    totalCount
    results { name value type }
  }
}
```

Sorted into groups by type under `CHART OF ACCOUNTS (N accounts):`, with lines of the form `"<name>" (<value>)`, the results make up `chart_of_accounts.txt` in the `tres-erp-rule-suggestions` skill of the TRES Finance plugin for Claude Code.